**Choosing when Claude Code compacts automatically**

If you set nothing, Claude Code chooses the point at which it compacts a conversation using a window tuned for the model in use. You can name your own threshold as a token count instead. It must be at least `100000`, and a number larger than the model's context window is capped at that window. To use a window of 500,000 tokens, add the `autoCompactWindow` key to any settings file:

```json
{"autoCompactWindow": 500000}
```